**Q: If auto mode blocks a command inside a subagent, do I ever get asked about it?**

You do as of Claude Code 2.1.349, under one condition: the session must be connected to Anthropic directly. In that case, auto mode, one of Claude Code's permission modes, also asks you about a command that it blocked in a subagent. The question waits until the subagent has finished, so expect it after the subagent's run rather than at the moment the command was blocked.